**Sessions stall for two minutes after each deploy**

Developers at Jonah's startup complain that sessions started during a deploy sometimes wait about two minutes in the queue. Each deploy restarts the orchestrator, the process that runs `spawn-runner` hooks to start runners in their Claude Code self-hosted environment (public beta on Team and Enterprise plans).

Jonah's orchestrator runs without `--shutdown-drain-sec`. When it receives `SIGTERM` or `SIGINT`, each running hook gets `SIGTERM` immediately, and Anthropic isn't told that the hook was stopped. A session whose runner didn't get started can then sit in the queue until Anthropic re-requests it, which happens once `--expected-spawn-seconds` has passed, 120 seconds by default.

The remedy is to start the orchestrator with the flag, such as `--shutdown-drain-sec 70`, so that `SIGTERM` gives hooks up to that many seconds to finish. It requires Claude Code v2.1.299 or later.